While a colleague pairs with her on a marina berth-booking assistant, a developer notices that her editor's built-in terminal now lists `admin` as the active `ant` CLI profile, although she never signed in there. She had run the Claude Console admin sign-in in a different window.

That sign-in has two kinds of effect. `unset ANTHROPIC_API_KEY` and `export ANTHROPIC_AUTH_TOKEN=...` touch only the shell that ran them. `ant auth login --profile admin --admin`, however, makes `admin` the CLI's active profile, and her other shells share that setting. Any client in them that relies on the active profile, the `ant` CLI included, can run as an admin with the organization-wide `org:admin` scope.

This lasts until she switches back. If `default` was active beforehand, she runs:

```bash
ant profile activate default
```